The complete-tasks skill, included in the Task Manager for GoHighLevel plugin from the Claude marketplace, marks GoHighLevel tasks as done or opens them again. It works on one task or several. Before changing anything, it shows exactly which tasks are affected, and it acts after approval. The skill applies when someone says a task is done or finished, reports that they called or sent it, or asks to tick off or close a task.